Organization webhook endpoints in the Claude API are a beta feature, and organizations that have HIPAA readiness enabled cannot use them. The restriction covers operations on those endpoints such as `POST /v1/organizations/webhooks/{webhook_endpoint_id}/regenerate_signing_secret`, which replaces a signing secret. For other organizations, Anthropic turns the feature on individually, and that regeneration request must include the header `anthropic-beta: webhooks-2026-10-07`.